**What is `{"type": "self"}` doing next to the agent IDs in a Claude Managed Agents roster?**

It lets the lead spawn a copy of itself. In a multiagent session (beta), a lead with that entry in `subagents.predefined_agents` can start a thread running its own copy alongside its specialists. In Python, where `reviewer` and `test_writer` are created agents:

```python
"subagents": {"type": "enabled",
              "predefined_agents": [reviewer.id, test_writer.id, {"type": "self"}],
              "inline_agents": {"type": "disabled"}}
```

The lead chooses whom to spawn from each entry's name and description, and the `self` entry is listed under the lead's own name. Its `description` can therefore say what a copy is for: "Plans and makes code changes and integrates specialist reports. A copy can be spawned to own one independent change." Roster names must be unique, and no agent should be named `self`.